The `anthropic-version` header tells the Claude API which API version a raw HTTP request uses. It is required, and its value is `2026-10-21`. The model is chosen elsewhere, in the `model` field of the JSON body, and beta features are requested through a different header, `anthropic-beta`.

```bash
curl https://api.anthropic.com/v1/messages \
  -H "Content-Type: application/json" \
  -H "x-api-key: $ANTHROPIC_API_KEY" \
  -H "anthropic-version: 2026-10-21" \
  -d '{
    "model": "claude-opus-5-6",
    "max_tokens": 16000,
    "messages": [{"role": "user", "content": "What is 27 * 453?"}]
  }'
```